**Plugins stored behind a login**

Olu, a platform engineer, publishes his company's Claude Code plugins as zip files in a private registry that refuses anonymous downloads. His stopgap has been downloading each zip himself and copying it to a shared drive.

Claude Code can fetch such zips directly through an `archive` plugin source, and it can authenticate the download with HTTP headers that Olu defines in a `headers` field. He has two places to put that field:

- **On the marketplace's `url` source**, the source the marketplace was registered from. An `extraKnownMarketplaces` entry in settings is one example.
- **On the plugin's own entry in `marketplace.json`**, written beside `source`. This placement needs Claude Code v2.1.238 or later.

If some teammates run a version older than v2.1.238, Olu should use the marketplace `url` source, since the entry-level option is not available to them.